# The grow-pipeline Skill: Purpose and Structure

`grow-pipeline` is a skill in Anthropic's Small Business plugin, published in the GitHub repository anthropics/knowledge-work-plugins. It fills a business owner's sales funnel from start to finish. It reads the market and the competition, produces a ranked list of named prospects with a reason attached to each, writes personalized outreach in the owner's own voice, and logs every touch to the CRM. It is intended for an owner who wants new business in general, someone who says "I need more leads" or "fill my funnel," rather than someone asking for one list or one email.

The work runs as a chain of four steps. A web-native market read comes first, followed by three other skills: `lead-finder` for the list, `outreach-composer` for the copy, and `crm-autopilot` for the record. The owner approves every handoff. Each of the chained skills has its own gates, meaning points where work pauses for the owner, and `grow-pipeline` loosens none of them.

The market read runs inline and is limited to what informs targeting, so it is not a full weekly brief. It scans public material on competitors and the market: sites and pricing, ad and social activity, job postings, and press. A competitor watchlist is used if one exists, and so is HubSpot win-loss data when HubSpot is connected, which the skill calls the sharpest signal available and notes is not public. The result describes what changed, which competitors appear in lost deals, and where demand is moving, with observed facts and inferences always labeled separately.

Claude is then instructed to show the owner this read and ask a single question: whether it changes who to target. When nothing material has changed, Claude is to say so in three lines and continue, because a quiet market is a valid answer.